**Q: I've always tested ads by swapping one word in the headline. Isn't that what the ad-manager skill in Anthropic's Small Business plugin does too?**

No, it argues against that approach. The skill's ad copy reference, `reference/ad_copy.md`, says that three headlines differing by a word "teach nothing after USD 600 of spend." It wants variants to be distinct bets instead, one testing the offer, one the angle (the reason to care) and one the format. An owner who wants only a single ad can still have one. In that case the skill tells Claude to deliver the one ad and say which bet it is making, so the owner knows what the ad is testing.